**Bare `400`, no `error_code`, Claude project tags endpoint. Checklist?**

For the Admin API for project tags (beta), a `400` without an error code has these causes:

- **An ID without the expected prefix.** If the endpoint expects a prefix and the ID lacks it, you get a `400`. The ID in a classic project's URL is an example.
- **A malformed request.** Either the body or a query parameter can be at fault.
- **A broken limit.** The request exceeds the limit on tag keys in a request or the limit on tags on a project.

The ID case is easy to confuse with a `404`. A `404` for one project or tag key means that the API can't find it, whereas a missing prefix returns `400`.